"Get file metadata" is the Claude Compliance API endpoint that describes a file referenced in chat messages:

```
GET /v1/compliance/apps/chats/files/{claude_file_id}
```

It returns metadata only, in a `FileRetrieveResponse` object, and does not download the file content. The bytes are served by a sibling endpoint, reached by adding `/content` to the end of the same path.